Embedding every screenshot and document from an eval run would make the report enormous, so the claude-api skill's full hill-climbing viewer decides by file size. A 500 KB image attached to a case of the Claude app under test is copied into the report, whereas a 10 MB PDF is offered only as a link to download. The dividing line is roughly 2 MB: smaller attachments are inlined, and bigger ones are not. The file that this limit keeps small is `report.html`.